**The path a model request takes from Claude Desktop**

A request to the model leaves Claude Desktop and is proxied to a model endpoint located inside the FedRAMP High boundary. The proxy in that path, which records metadata for each request but not its content, is the Claude for Government service. The conversation itself is held on the user's device, with a copy of selected categories going to the agency's OpenTelemetry collector only when they are chosen in **Telemetry content capture**.